**Allowed connectors**, **Approved plugin sources**, and **Blocked plugin sources** are the only Claude for Government Config lists that an organization owner can lock for a directory group within the organization. No other setting is lockable at that level. When one of the three is fixed with **Must use this value**, the effect extends to the people governed by that group's settings. This is a lock on an organization group setting.